A product manager at an online home-goods shop has to explain to her director what a shopper-facing assistant and a staff-facing assistant would each handle. She uses the ACME retail demo in Anthropic's anthropics/commerce-agents repository as her illustration, because it runs both over one catalog.

On the shopper side, the storefront searches, compares products, plans purchases, fills the cart and stages checkout. It also keeps memory across restarts.

On the staff side, the merchant portal shows a morning digest. It stages three kinds of change: restocks, listing fixes and promotions. Staging means the change is prepared and shown on a preview card, and the portal applies it from that card. Her summary for the director: the storefront takes a shopper as far as a staged checkout, and the portal prepares store changes and applies them from the preview card.